# Briefing: the six single-operation tags of the Zoom Scheduler API

The Zoom plugin's Scheduler reference, kept in the repository anthropics/knowledge-work-plugins, counts 21 endpoint operations, 13 path templates and 9 tags for the Zoom Scheduler API. A tag is a label that groups operations. Three tags (availability, scheduled events and schedules) have five operations apiece. The remaining six have exactly one each, and this briefing covers those six along with their operation IDs, the names assigned to each operation.

**Four of the six use GET.**

- Under analytics, GET `/scheduler/analytics` reports analytics, and its ID is `report_analytics`.
- Under Routing Forms, GET `/scheduler/routing/forms/{formId}/response/{responseId}` fetches a routing form response, and its ID is `Getroutingresponse`.
- Under team, GET `/scheduler/teams` is summarized as "List team", and its ID is `Listteam`.
- Under users, GET `/scheduler/users/{userId}` gets a user, and its ID is `get_user`.

**Two of the six use POST.**

- Under scheduling links, POST `/scheduler/schedules/single_use_link` is the single use link operation, and its ID is `single_use_link`.
- Under shares, POST `/scheduler/shares` creates shares, and its ID is `create_shares`.

**Spelling and paths need care.** Four of these IDs are lowercase words joined by underscores, while `Getroutingresponse` and `Listteam` begin with a capital letter and run their words together. The tag named team is singular, but its path ends in the plural `teams`. The scheduling links operation is located beneath `/scheduler/schedules` although it does not belong to the schedules tag. Only two of the six paths carry placeholders: the Routing Forms path needs a `formId` and a `responseId`, and the users path needs a `userId`.